Two bots are planned for a telecom retailer's Claude Enterprise (claude.ai) organization. One handles arrivals and departures of store staff. The other creates and retires regional teams. The developer would like each bot to hold only the permission that its job takes.

Write access in the Admin API's user management endpoints splits along the same line, with a scope on each Enterprise Admin API key:

| Bot | Calls | Scope |
| --- | --- | --- |
| Arrivals and departures | `POST` and `DELETE` on member and invite endpoints | `write:members` |
| Regional teams | `POST` and `DELETE` on group endpoints | `write:rbac_groups` |

One case crosses the split. Assigning the `managed` role, whose permissions come from the custom roles attached to a member's groups, requires `write:rbac_groups` in addition to `write:members`. If the arrivals bot invites people as `managed`, or moves them to that role, its key needs both scopes.